**Adding or removing event types on an organization webhook endpoint**

To add an event type to an existing endpoint for Anthropic's organization webhooks (beta, Claude API), send every type you want to keep along with the new one. Types left out of the update are removed, because the list is overwritten rather than merged. Unsubscribing from everything by sending `[]` has no effect on the list, so use `"state": "disabled"` or delete the endpoint to stop deliveries. The field that behaves this way is `enabled_events`.